No capital letter survives in an automatically derived Claude tool name, and not every capital is marked by an underscore. `my_json_parser` comes from `MyJSONParser`, `parse_json` from `ParseJSON`, `get_weather` from `GetWeather`, and `s3upload` from `S3Upload`. What decides each underscore is the context of the uppercase letter, meaning the characters around it. This is the tool name conversion that the Anthropic Java SDK applies to a tool class's simple name when no `@JsonTypeName` annotation supplies a different one.